"Curate a dataset" is the fine-tuning step that decides what Claude will be trained on. For legal summarization, the dataset should include the original legal documents alongside the summaries you corrected. Having both sides is what lets Claude learn the behavior you want: it sees the input document and the summary that meets your standard. Fine-tuning, the retraining of Claude on such custom data, is currently available only through Amazon Bedrock.